Anthropic's incident response agent is a case study in "Zero risk isn't the job: a CISO's guide to agentic AI," by Deputy CISO Jason Clinton. His team assessed it with four questions covering untrusted content, actions, blast radius and observability. On the first, the answer was none: the agent's inputs were Anthropic's own logs and internal Slack, so a prompt injection (attacker instructions hidden in content the agent reads) would require an insider or a compromised account rather than an anonymous attacker. On the second, it could read everywhere, but wrote only new documents and Slack messages, with no edits, deletes, permission changes or external endpoints.